"Can the help desk just tell us when something arrives?" asks the backend engineer at an electric car charging network. Drivers open Zendesk tickets about broken chargers and double charges, and he would prefer that Zendesk start the sorting rather than have his code go looking for new work.

What he describes is a push-based integration of Claude ticket routing. It runs in three steps:

1. The support ticket system, Zendesk in his case, sends a webhook event to his routing service, and that event triggers his code.
2. The routing service uses Claude to classify the ticket's intent, meaning what the driver wants.
3. The service routes the ticket accordingly.

To build it, he wraps his classification script in a service and exposes a public endpoint that can receive the events. He should also confirm that his ticketing system's APIs support this design.